Completing a booking for a tour or activity found through Claude takes place on civitatis.com. The traveler gets there with a secure checkout link, which is provided after a session has been added to the cart. This cart-then-link sequence is how booking works in the Civitatis plugin from the Claude marketplace.